**Q: I'm new to Sentry releases. How do I record a deployment, upload source maps, and see which files changed?**

Each of those has its own sub-path under the release, `/api/0/organizations/{org}/releases/{version}/`. The sentry-api skill's reference in Anthropic's claude-tag-plugins repository describes them this way:

- `commitfiles/` is read with GET and lists the changed files.
- `deploys/` accepts GET to read deploys and POST to add one. The POST body has `environment`, `name`, `url`, `dateStarted` and `dateFinished`.
- `files/` holds source maps and debug files and accepts GET and POST.

Watch the format on that last one: a POST to `files/` is sent as `multipart/form-data`, while the deploy POST carries a JSON body.